**I'm building a usage dashboard for our Claude agent. Under which field do cached tool definitions get counted?**

It depends on whether the request wrote the cache or read it. Suppose your Messages API request has `"cache_control": {"type": "ephemeral"}` on the last tool in `tools`, which caches all the tool definitions as one prefix. The first such request reports the token count of all those definitions in `usage.cache_creation_input_tokens`. Later requests that arrive within the cache lifetime, 5 minutes by default, report the same tokens in `usage.cache_read_input_tokens` instead. Chart both fields: the tool tokens shifting from the creation column to the read column shows that follow-up calls are hitting the cached definitions.